An **Internal use** to **Customer use** switch in the Verification Portal isn't always self-service; Anthropic support handles some of them. Examples are organizations whose company accepted the terms for Enterprise Frontier Safeguards (in beta on Claude Platform), organizations with Cyber Verification Program access, and organizations with any form of zero data retention. **Internal use** means only your team uses Claude, while **Customer use** means people outside your business use your product or service.